Before wiring real tools into a planned group of cooperating agents, Wei, a computer science student, wants the smallest possible test that the agents can hear each other.

The fixed N-agent team example in the Claude Cookbook's async multi-agent orchestration recipe (Python SDK with asyncio, `MODEL = "claude-opus-4-8"`) is that test. A fixed team has its members set from the start, here three agents: one lead and two helpers. Each gets a one-line persona, such as a backend engineer named Ada for `helper1` and a designer named Bo for `helper2`. All three share a system prompt template:

```python
TEAM_SYSTEM = "You are {name}, one of 3 agents working together (peers: {peers})."
```

The agents only introduce themselves to each other through `send_message`, the tool that delivers text to other agents. There is no domain tool, so the run exercises the messaging path alone. The lead writes a one-sentence summary of the team and ends the run.